Ten hours of running time add $0.80 toward a Claude Managed Agents session's spend cap, at a rate of $0.08/hour, and 100 web searches add $1, at $10 per 1,000. Model tokens count too, each at the list price of the model that served them. Negotiated discounts play no part in the calculation, so a discounted customer can be billed less than the amount that triggered the session budget. The undiscounted total that the platform tracks is called list cost.